**When Zoom complains about missing scopes, can I just add whichever ones sound related until the call goes through?**

The Token and Scope Troubleshooting guide in the Zoom plugin for Claude advises against that, in plain words: "Do not guess scopes." Instead, look up the failing endpoint in the plugin's `zoom-rest-api` references to find the scopes it requires. For role-based access control (RBAC) and for strategies to validate scopes, the guide points to `general/references/authorization-patterns.md`. This lookup is the third step of its triage checklist, coming after you have identified your token and recorded the exact endpoint and operation that failed.